**Letting an agent load plotly from its CDN**

The data analyst agent in the Claude Cookbook needs network access to load plotly from its CDN. The tutorial meets that need by opening the network completely, which has a cost: the agent can then reach anywhere on the internet, and a host allowlist is the right choice for production. In the Python config of its Claude Managed Agents environment (the container spec), the open setting is the `unrestricted` networking type:

```python
"networking": {"type": "unrestricted"}
```